A maintainer of an open-source storage project wants to know whether an automated reviewer looks only at the lines that changed or can notice an older problem nearby. Anthropic reported an example from early access to Code Review in Claude Code. On a ZFS encryption refactor in TrueNAS's open-source middleware, Code Review surfaced a pre-existing bug in adjacent code: a type mismatch that was silently wiping the encryption key cache on every sync. Anthropic described it as a latent issue in code that the pull request happened to touch, the kind of thing a human reviewer scanning the changeset would not immediately go looking for. In that case the finding concerned a bug that existed before the refactor.